**I think I closed my terminal partway through installing Claude Code, and the output I saved says it was killed with exit code 129. Did I break something, or is my machine short on memory?**

Code 129 indicates an interruption, and so do 130 and 143. When the macOS/Linux install script reports `Installation was killed before it could finish` with one of those three codes, something cut the install short, and a closed terminal is a typical example. The code associated with running out of memory is a different one, 137 on Linux.

The fix is to run the install command again:

```bash
curl -fsSL https://claude.ai/install.sh | bash
```